Priya, a platform engineer, has just locked down outbound traffic on the machines that run her company's Claude Code sessions. She wants proof that the lockdown works without experimenting on a machine that serves real work.

Her machines are self-hosted runners behind the self-hosted Agent Proxy, which is in public beta. The lockdown is the runner egress rule, which limits what a runner can reach. To check what the rule blocks, she starts a throwaway container or VM from the runner image, under the same egress rule as the real runners and with the same hosts entry.

On a throwaway VM, she leaves off the outbound rules of any firewall outside the VM. Only the egress rule then blocks traffic, so a blocked connection shows the rule at work rather than the outer firewall. She then runs the egress check script, `egress-check.sh`, there.